**What values do I give `prefix_mismatch_behavior`, and is setup needed?**

*New to this field on the Claude API, using Claude Opus 5.6.*

`thinking.block_binding.prefix_mismatch_behavior` decides the fate of a thinking block that fails the history-editing check, meaning the system prompt, tools or an earlier message changed after the block was produced. `"error"` fails the request. Resending with `"drop_block"` gets you past the 400.

The field is in beta, so send this header with it:

```
anthropic-beta: thinking-binding-controls-2026-08-01
```

Leave the header off and the request gets a different 400, one ending `block_binding: Extra inputs are not permitted`. Note that `"drop_block"` doesn't cover a tampered signature, which always fails, and your harness still needs to stop editing history.